The key test of prompt clarity in Anthropic's "Be clear and direct" principle uses a human reader as a stand-in for Claude. Show the prompt to a colleague with minimal context on the task and ask them to follow it. If they would be confused, Claude will be too. The test applies to current Claude models, including Claude 4.6 and later models and Claude Haiku 4.5.